# Administrator's Upgrade Checklist for Claude Code 2.1.323

Use this list when rolling out Claude Code 2.1.323 to a team that relies on managed settings, self-hosted runners or other vendors' models.

1. **Relocate `policyHelper` variables.** A `policyHelper` in managed settings stopped taking environment variables from user files and `--settings` files. Set what it needs in managed `env` or in the shell that launches Claude Code.

2. **Check the JSON of every `--settings` file.** If such a file isn't valid JSON and contains a `sandbox` key, start-up stops. A key that switches the sandbox off triggers the stop too.

3. **Note what untrusted repositories lost.** On self-hosted runners under `--trust-workspace false`, and in VS Code sessions in an untrusted folder, the repository's settings can no longer disable the user's hooks or turn plugins on or off.

4. **Look for model IDs that Claude Code doesn't recognize.** The context window assumed for them rose from 200K to 1M. Running `/autocompact` makes a session compact earlier, and this variable keeps the 200K assumption:

   ```bash
   CLAUDE_CODE_DISABLE_1M_CONTEXT=1
   ```

   Set it early for sessions on other vendors' models that have a smaller window. Once full, those sessions can fail every turn until `/clear`.

5. **Search for `MCP_SDK_GENERATION=v1`.** Because the v1 MCP client is removed, this value now starts the v2 client in a compatibility mode, which has an earlier handshake and relaxed OAuth sign-in checks.

Items 1 and 2 both involve `--settings` files: the first concerns which variables reach the helper, and the second concerns whether Claude Code starts at all.